**Interactive mode in the Claude Code GitHub Action**

Interactive mode applies when a workflow gives the Claude Code GitHub Action no `prompt` input. Claude waits for the trigger phrase, which is `@claude` by default, and then responds to the request that comes with it. The phrase is recognized in these places:

- a comment on an issue or pull request
- a pull request review
- the body or title of a newly opened issue

Progress and results show up as a comment on the issue or PR that triggered the run, and Claude updates that comment as it works.